The README for Earnings Reviewer, a managed-agent template in Anthropic's `anthropics/financial-services` repository, gives two pieces of guidance on steering events. It points readers to `steering-examples.json` for examples, and it says to fan out across a coverage list from your own orchestration layer, with "one session per ticker." The repository's template table shows the form of this agent's steering event:

```
Process earnings: <ticker> <period>
```